**Plugin (Claude Cowork)**

A plugin in Claude Cowork is a packaged set of skills built around a job. A single skill is one playbook. A plugin is several: it bundles multiple skills together with the connectors and subagents that those skills depend on. A subagent here means a purpose-built helper that a skill can spin up to handle one part of the work in its own context.